A furniture factory's production scheduling tools run at `mcp.internal.example.com`, which resolves to a 10.x address. The developer manages that DNS zone and wants a planning agent to use the name.

Self-hosted Claude Managed Agents supports this with a second list. Its server reaches allowed Model Context Protocol (MCP) servers, which give agents tools for other systems, only at public addresses by default. For a hostname that resolves into `10.0.0.0/8`, `172.16.0.0/12`, or `192.168.0.0/16`, the name goes in both `mcp.allowed_hostnames` and `mcp.private_hostnames` in the settings file:

```yaml
mcp:
  allowed_hostnames:
    - mcp.internal.example.com
  private_hostnames:
    - mcp.internal.example.com
```

The `mcp.private_hostnames` entry never includes a port. With both entries in place, the developer applies the change. Marking a name as private is appropriate only when you control its DNS records, as this developer does.